`deny_reason` has one intended reader, the end user whose request was blocked. It is text returned by the AI security server, the HTTPS service that issues allow or deny verdicts in Inference hooks (available only to Claude Enterprise organizations). What the server puts there is what the user sees on a block. The text is truncated at 500 characters, so a 700-character explanation would lose its last 200 characters before the user reads it.